The metrics-review skill in Anthropic's product-management plugin includes a sample OKR, an Objective paired with measurable Key Results:

```
Objective: Make our product indispensable for daily workflows

Key Results:
- Increase DAU/MAU ratio from 0.35 to 0.50
- Increase D30 retention for new users from 40% to 55%
- 3 core workflows with >80% task completion rate
```

Two of the Key Results move a metric from a baseline to a target. DAU/MAU is the fraction of monthly users who come back daily, and D30 retention is the share who return after 30 days. The third sets a task completion rate for core workflows.